One shared assistant serves every tenant of a project-tracking SaaS, and its PHP developer has been hunting for a place on the agent to paste each tenant's GitHub login. In Claude Managed Agents (beta, under `$client->beta` in the Anthropic PHP SDK), that login goes elsewhere. The agent declares an MCP server, the external tool server it calls, by name and URL with no auth. Credentials for MCP servers, such as the GitHub MCP credential or an OAuth credential for Slack's MCP server, are stored in a vault, and each session attaches the vault it needs through `vaultIDs`. The `::with()` call below needs PHP SDK 1.0.0 or later.

```php
use Anthropic\Beta\Agents\BetaManagedAgentsURLMCPServerParams;

// Goes in the agent's mcpServers list; no auth here
$server = BetaManagedAgentsURLMCPServerParams::with(
    name: 'github',
    url: 'https://api.githubcopilot.com/mcp/',
);

// The session brings the credentials
$session = $client->beta->sessions->create(
    agent: $agent->id,
    environmentID: $environment->id,
    asyncTools: ['type' => 'enabled'],
    vaultIDs: [$vault->id],
);
```